Three administrators at a housing agency each insist they never restricted hosts, yet one programmer's previewed pages in the Code tab of Claude Desktop are missing outside content. Guessing from what the preview loads has settled nothing. In Claude for Government, on Claude Desktop 6.6395.0 or later, a saved **Allowed network hosts** list (the hostnames that tools may reach) limits that preview, even when the list is empty, so they need to know whether one applies to him.

On the **Config** page in the admin portal, an administrator opens **Compare config across levels**, looks up the programmer, and selects **Final only**. If **Set by** reads **Anthropic default** for **Allowed network hosts**, the agency has saved no list for him at any level that applies.